**A kickoff conversation about an EFS bucket on Google Cloud Storage**

*A project lead and a cloud engineer discuss customer-owned storage, a feature of Enterprise Frontier Safeguards (EFS), which is in beta.*

**Lead:** What ends up in the bucket?

**Engineer:** A workspace's Sealed Safety Data. The bucket is in our own cloud account, but our team can't read that data.

**Lead:** How do we know we have EFS at all?

**Engineer:** We're on Claude Platform, so we open the Programs page in the Claude Console. If our organization has access, EFS appears there with a **Configure** button.

**Lead:** Who does the Console work?

**Engineer:** An Organization Admin gets the setup file and connects the bucket. If we were on Claude Models on Google Cloud (Anthropic managed), that person would be someone holding `roles/claude.admin` on the Google Cloud project whose organization will use the bucket.

**Lead:** And where does the admin connect it?

**Engineer:** On Claude Platform it's the Data retention page, with **Organization** selected at the top. **Connect storage** is there. We check now that **Google Cloud Storage** can be selected. If it can't, we contact our Anthropic account team before we begin.

**Lead:** What follows once that's clear?

**Engineer:** There are three parts. We check our Google Cloud organization policies, then create and test the bucket, then use it in a workspace. Through the Console, we create the bucket with Terraform and connect it there. Through the Admin API, we register it, create it with a Terraform file from the Console, and activate it.